**Q: What flags does the claude-api skill's eval runner scaffold take? And is it Node only?**

The scaffold, `runner-scaffold.mjs`, is the starter script for running a Claude app against eval cases, and its CLI surface has four flags: `--variant`, `--model`, `--reps` and `--timeout-s`. It is not tied to Node, since either `node` or `bun` can run it, and you should use whichever one is on your PATH. Expect one extra step at the start: the scaffold's harness-integrity gate makes the first run exit with code 2 until you, the user, run it once with the separate `--approve-harness` flag.